**The user sees less than the response contained**

Output from the sample Python loop for async tools on the Claude Messages API can be shorter than what Claude returned. The cause is the block type. Printing in that program is limited to blocks of type `text`. If you inspect the response's `content` and find words that never reached the user, check whether they arrived in a `thinking` block, which the program doesn't display.